Claude Mythos Preview (`claude-mythos-preview`) shares a newer tokenizer with Claude 4.7 and later models. A tokenizer turns text into tokens, the pieces that models process, and this one produces approximately 30 percent more tokens for the same text than earlier models do. The figure is approximate, as language and content type affect counts too. For the number that a given request uses, count it with the Claude API's Token counting feature and the ID of the model in question.